**Before I run the tool-call test, what does "ready" look like on Docker Compose? Our Claude Enterprise MCP tunnel uses a server certificate we supply, freshly renewed from a new CA, on a couple of hosts.**

Go host by host. Each one has to meet one of two conditions:

- You created its containers again after copying the new certificate files.
- Its proxy log shows `TLS certificate reloaded` with a time later than that copy.

Read the log from the install's deployment directory:

```bash
docker compose logs --since 1h mcp-proxy
```

Compare timestamps, since a reload line from before the copy doesn't count. Hosts can qualify in different ways, but all must qualify before you test. The old certificate authority (CA) is revoked only after the test passes.